**Q: Our overnight batch job on Claude Opus 5.5 generates very long documents using `output-300k-2026-03-24`. Safe to move it to Claude Opus 5.6?**

Claude Opus 5.6 isn't among the models listed for that beta header. On the Message Batches API, `output-300k-2026-03-24` allows up to 300k output tokens for Claude Opus 5.5, Opus 5, Opus 4.8, Opus 4.7, Opus 4.6, Sonnet 5.5, Sonnet 5, Sonnet 4.6 and Haiku 5.5. Among the four latest models, Claude Haiku 5.5 is the only one named; Claude Fable 5.2, Opus 5.6 and Sonnet 5.6 are all absent. The header is a beta feature for batches, while the synchronous Messages API limit for these four latest models is 128K tokens.